A freelance developer named Aisha is building a dashboard for a newsroom client. She wants a thread's events from a Claude Managed Agents session to come to her page as a stream, rather than fetching them as a list.

In the Claude API's beta sessions API, that job belongs to Stream Session Thread Events. The method is GET, and the path names the session, then the thread, then ends in `/stream`:

```
GET /v1/sessions/{session_id}/threads/{thread_id}/stream
```

Aisha places the session's ID in `{session_id}` and the thread's ID in `{thread_id}`. One detail is easy to get wrong: `/stream` attaches directly after the thread ID, with no `/events` segment before it. The path that ends in `/events` is a different endpoint, List Session Thread Events.